# Briefing: where key mismatches are handled in Claude for Manufacturing

**Subject.** How Anthropic's Claude for Manufacturing plugin deals with records from different plant systems that fail to line up.

**One owner.** Joining sources and classifying key mismatches happen in a single skill, `data-consolidate`. It is the plugin's foundation layer, and data-dependent skills take its dataset as their default input in place of the raw sources.

**The identifiers.** A key is an identifier that links a record in one system to a record in another. The skill uses part number, production work order, sales order, lot, asset and supplier. The join itself is organized around five anchors: part, production work order, sales order, lot and asset.

**What happens to a failed match.** Each key that does not match is assigned to one of eight mismatch classes. The skill goes beyond reporting how many failed and proposes the correction for each one. No correction is applied until the user says yes.

**What is delivered.** A run produces the dataset as an XLSX file and a data quality report in HTML.

**The limit to remember.** The default has exceptions. Three skills in the plugin read a raw export in addition to the consolidated dataset, and `data-consolidate` says they are right to. The reasons are that the dataset carries no high-frequency sensor trace and that a normalized value is not always the value as it was recorded. The file `shared/contracts/consolidated-dataset.md` sets out what the dataset is authoritative for.